**Which skills a shared-state Zoom App needs**

Building a Zoom App in which meeting participants work on the same state calls for two kinds of help: one with Collaborate Mode and App Communication, and one with authentication. The Collaborative Apps guide in the Zoom plugin for Claude, part of Anthropic's knowledge-work-plugins repository, assigns the first to zoom-apps-sdk, which it marks as primary, and the second to oauth. Its skill chain begins with zoom-apps-sdk for Collaborate and Communication and then moves to oauth for authorization.